`api_key_id: null` is what the Usage and Cost Analytics API (beta) reports for requests made without an API key. Requests from the Claude Console are one example, and requests made with a Workload Identity Federation token are another. For the token case, attribution is still available through `actor`, the dimension for who a request is attributed to, which holds the service account that the token acts as.